A consistency test in a moving company's quote-assistant backend keeps failing. It sums daily Claude cost rows and compares them with a single total, and both queries start and end at 16:45 UTC on the same dates.

Matching timestamps don't guarantee matching periods in Claude Platform's beta Usage and Cost Analytics API. Both `starting_at` and `ending_at` are rounded down: to a UTC bucket boundary when `time_bucket_width` is set, and to the hour when it isn't. The query with `time_bucket_width=1d` therefore runs from midnight to midnight UTC, while the query without a width runs from 16:00 to 16:00.

The test becomes valid when both ends sit on a boundary that neither read moves. Because one query uses `1d` buckets, that boundary is UTC midnight, which is also on the hour and so stays fixed for the unbucketed query.